**Q: I've reviewed plenty of services, so I'd guess the mcp-builder checklist cares about network failures, duplicated code and consistent return shapes. Is that accurate?**

Yes, all three appear under code quality. The checklist in the mcp-builder skill's Node/TypeScript MCP server guide (anthropics/skills, for existing projects on v1 of `@modelcontextprotocol/sdk`) asks that every network operation deal gracefully with timeouts and connection errors. It wants common functionality pulled out into reusable functions, and it wants similar operations to have consistent return types. On reuse, the guide's best practices go further: never copy-paste similar code between tools, and share common operations such as pagination, filtering, field selection and formatting.